**Naming rules for a plugin manifest**

*My plugin is called `Release_Notes` and the upload keeps failing. Are names really that strict?*

Yes. For uploads to the Claude Enterprise Plugins API, the manifest's `name` accepts lowercase letters from any alphabet, digits and hyphens, with a maximum of 64 characters. Capitals, spaces, underscores and other punctuation are rejected, so `Release_Notes` fails on two counts.

The upload needs exactly one manifest, located at `.claude-plugin/plugin.json`, and it must declare `name`. The `displayName` field holds up to 64 characters and `description` up to 500. A version that meets these rules:

```json
{
  "name": "release-notes",
  "displayName": "Release Notes",
  "description": "Drafts release notes."
}
```

Breaking a manifest rule returns `400`, and no plugin or version is stored.